**A file changed and nobody was asked**

Marcus administers Claude Desktop for a translation bureau's third-party (3P) deployment. He required approval for writing and editing files, yet a translator found a glossary altered with no prompt at all.

His `builtinToolPolicy` (since 1.8089.0), the key that sets approval per built-in tool, had `ask` on `Write` and `Edit` alone. The value `ask` makes each matching call need user approval, but with only those two covered, Claude's shell commands can change files without a prompt. The shell tool, `Bash`, needs the same setting:

```json
{
  "builtinToolPolicy": {
    "Write": "ask",
    "Edit": "ask",
    "Bash": "ask"
  }
}
```

Unattended work is affected by these approvals. After two hours, a scheduled task in the Claude tab skips unapproved calls, so the bureau's overnight glossary update may finish without those steps if nobody answers.